A cloud engineer on a Mac running Sonoma has done two things correctly: he quit Excel and ran the `defaults write` command for Office developer extras, and he turned on Safari's web developer features. Safari still refuses to list the Claude panel and says "No Inspectable Applications".

On macOS Sonoma and later, a third setting is required, the Developer Tools allowlist. He opens System Settings → Privacy & Security → Developer Tools and toggles **Terminal** on.

The debug command of Anthropic's claude-for-msft-365-install plugin counts this as gate 3 for inspecting the Claude Office add-in with Safari Web Inspector. It explains that without the allowlist, Safari's Develop menu shows "No Inspectable Applications" even when gate 1 (Office developer extras) and gate 2 (the Safari Develop menu) are open. The command singles it out as the gate that everyone misses.